Mei-Ling manages Claude Desktop for a chain of veterinary clinics whose settings all come from the Admin Console. To try something new quickly, she added Auto mode rules through her MDM tool instead, and they vanished as soon as the app picked up its central settings.

With Claude Desktop v6.28899.2 (2026-11-19), the guidance for `autoModeRules` and the Beta key `sshHostSandboxUnavailable` was to set them at the place the settings come from. Where a configuration server or the Admin Console sends the settings, both keys belong there, because in a device profile they are dropped once the served settings apply.

Moving the keys also suits a fleet that is only partly updated. Older versions skip a key they do not know in served settings or in a local configuration file and apply the rest, whereas older Linux and Windows versions can refuse a device profile over unknown keys.